**RedactMemoryVersion: the exception to immutability**

RedactMemoryVersion clears the contents of a memory version in Claude Managed Agents (beta), even though memory versions are otherwise immutable snapshots of mutations in a memory store.

```
POST /v1/memory_stores/{memory_store_id}/memory_versions/{version_id}/redact
```

Four fields are emptied: `content`, `content_sha256`, `content_size_bytes` and `path`. The actor and the timestamps are preserved. Redaction continues to work after the store has been archived. As with other memory store endpoints, the beta header is `agent-memory-2026-07-22`.